A hotel group's booking agent sends model calls through a relay that another department owns. The relay rejects answers delivered in pieces, and its owners won't change that behavior. The developer needs the server to request whole answers.

In self-hosted Claude Managed Agents, the relay is a model gateway, and the solution is to turn off streaming. Otherwise every turn fails against a gateway that refuses streamed calls. Follow three steps in order:

1. Increase the read timeouts on the model gateway and on its proxies until they match `limits.model_call_timeout`, which defaults to 20 minutes.
2. If the server uses a provider other than `gateway`, remove the settings that `gateway` doesn't accept, such as `inference.model_fallback`. The server won't start with them in place. Then switch to the `gateway` provider.
3. Set `inference.gateway.streaming` to `false` and apply the change.